**Q: My SSH Code sessions in Claude Desktop used to sit on "Reconnecting…" forever whenever I switched networks, and slow links kept dropping. Did that ever get better?**

Yes, in Claude Desktop v1.40609.0 (2026-08-27), which improved how SSH Code sessions reconnect. High-latency links stopped dropping their own connection. A network change in the middle of a stream became something the app noticed within seconds. An unreachable host was no longer re-dialed every few seconds in the background. The error display changed as well: the session began showing the specific connection error with a Try again button, replacing the generic message or the indefinite "Reconnecting…" that you remember. On an older version, update to get these improvements.